# Questions about when Claude Code doesn't start in auto mode

Auto mode, in which a classifier model reviews actions instead of you, is the built-in starting permission mode for terminal and VS Code extension sessions from Claude Code v2.1.283. Several cases start elsewhere.

**What does `disableAutoMode` do to the built-in default?**
If any settings file sets `disableAutoMode` to `"disable"`, the built-in starting mode is `default`, the config value for Manual mode.

**Do `claude -p` and the Agent SDK default to auto?**
No. Their built-in starting mode is `default` as well. Before v2.1.302, these runs could start in auto mode when they didn't fetch feature flags.

**Does the HIPAA configuration change the default?**
On v2.1.285 through v2.1.325 it does: a session starts in `default` when the organization has the configuration applied and the session is eligible for it. Other versions use the usual terminal and VS Code extension default.

**I asked for `auto` explicitly. Why did I get Manual?**
Claude Code substitutes Manual whenever auto mode is unavailable, whether a flag, a settings file, or the built-in default chose it. An unsupported model or a settings file that turns auto mode off are examples of unmet availability requirements. Anthropic can also turn it off temporarily server-side.

**Will the `auto` default override my own setting?**
A non-`auto` `defaultMode` in `~/.claude/settings.json` keeps applying when no other settings file sets one. Claude Code asks a single time, in the terminal or VS Code extension, whether to switch that setting to auto mode. It asks on Pro, Max, Ultra, and Team plans and in sessions that don't fetch feature flags. Declining changes nothing.